**Which field adjusts thinking in a PHP or C# project?**

A PHP developer and a C# developer both want Claude Opus 5.6 to think more on hard tasks, and both need the same control under different names. In PHP, as in Java, it is written `outputConfig.effort`. In C#, as in Go, it is written `OutputConfig.Effort`. The control is called effort, it is the principal lever for the amount of thinking, and its base form in the Claude API is `output_config.effort`.